An elementary school vice principal wants colleague-specific coaching inside Claude, but she isn't technical. She worries that setup will mean generating secret codes, pasting them into settings and keeping track of them afterward.

The Cloverleaf plugin for Claude doesn't ask for that. It connects through a secure browser sign-in, using OAuth, and there are no API keys to manage. Cloverleaf's marketplace listing says that connecting takes seconds.

There is one prerequisite: the plugin requires a Cloverleaf account with completed assessments. Those are the personality and strengths assessments, such as DISC or Enneagram, that Cloverleaf turns into coaching. If the vice principal has such an account, she adds the plugin to Claude, signs in through her browser, and can begin asking about the staff she works with.